Code that sets a thinking budget on Claude Opus 4.6, 4.5, or 4.1 should set an effort level instead on Claude Opus 5.6. Code that turned thinking off on Claude Opus 5, 4.8, 4.7, 4.6, 4.5, 4.1, or Claude Sonnet 5 has to lose its `disabled` thinking type. Messages API requests written for Claude Sonnet 5.5 have another value to delete, the `between_tools` thinking type.